**Claude GitHub App install on organization-owned repositories**

The Claude GitHub App is what you install and grant repositories to so that a Claude Code project can use them. When a repository belongs to a GitHub organization, only an owner of that organization can complete the install. If you aren't an owner, GitHub sends the owner an install request, and the project can't use the repository until that request is approved. Projects are in public beta on Pro, Max, Ultra, Team, and Enterprise plans.